**Day 1 schedule in the HR plugin's `/onboarding` output: what's on it, hour by hour?**

The output template of the `/onboarding` skill, in the `human-resources` plugin of Anthropic's anthropics/knowledge-work-plugins repository, lays out seven blocks. At 9:00 the manager leads welcome and orientation. IT setup and a tool walkthrough follow at 10:00 with IT or the onboarding buddy. Team introductions are at 11:00, and a welcome lunch with the manager and team is at 12:00. The afternoon starts at 1:30 with a company overview and values session with the manager, who then covers role expectations and the 30/60/90 plan at 3:00. At 4:00 the new hire has free time alone to explore tools and docs.